**Checking before I script this: when I update a Claude project's tags through the API, tags I don't mention are left alone, right? I'd hate to wipe them by accident.**

Right, they are kept. The Claude API's beta Organization endpoints use one path for reading and changing a project's tags:

```
GET  /v1/organizations/apps/projects/{claude_project_id}/tags
POST /v1/organizations/apps/projects/{claude_project_id}/tags
```

The `GET` retrieves the project's tags. The `POST` sets or removes tags by merging your changes into the tags the project already has, and the values of keys that the request doesn't name are kept. To remove a key's value, name that key and send `null` for it.